**How to manage channel mention groups with the Zoom Team Chat API**

The Team Chat reference in the Zoom plugin for Claude (anthropics/knowledge-work-plugins) lists 7 operations under the tag Chat Channel Mention Group. They sit on three paths, all below a channel identified by `{channelId}`.

**Step 1: confirm the scopes.** According to the reference, scope names are defined for each operation and are frequently granular. Look up the exact scopes on the Zoom API Hub operation page before implementing any call below.

**Step 2: list or create groups.** GET runs `getChannelMentionGroup` and POST runs `createChannelMentionGroup`.

```
GET  /chat/channels/{channelId}/mention_group
POST /chat/channels/{channelId}/mention_group
```

**Step 3: update or delete one group.** Add the group's ID to the path. PATCH is `updateChannelMentionGroup` and DELETE is `deleteAChannelMentionGroup`.

```
PATCH  /chat/channels/{channelId}/mention_group/{mentionGroupId}
DELETE /chat/channels/{channelId}/mention_group/{mentionGroupId}
```

**Step 4: manage the group's members.** Append `/members`. GET lists the members (`listTheMembersOfMentionGroup`), POST adds channel members to the group (`addAChannelMembersToMentionGroup`), and DELETE removes them (`removeChannelMentionGroupMembers`).

```
GET    /chat/channels/{channelId}/mention_group/{mentionGroupId}/members
POST   /chat/channels/{channelId}/mention_group/{mentionGroupId}/members
DELETE /chat/channels/{channelId}/mention_group/{mentionGroupId}/members
```

Two of the seven operations use DELETE, and only the `/members` suffix separates their paths. Without the suffix, DELETE deletes the mention group itself. With it, DELETE removes members from the group. The path segment is the singular `mention_group`, even for the call that lists a channel's groups.